**Separating my pages from the ones colleagues sent me**

Aisha, a product manager, uses a small tool that her teammate built with the TypeScript Agent SDK to browse published pages. She wants two groups on screen: what she owns and what others have shared with her. The teammate has been guessing ownership from the titles.

The `Artifact` tool's list output marks this directly, but only on listings whose scope isn't `"mine"`. On those, each row carries `rel`, which is `"mine"` when the user owns the artifact and `"shared"` when it was shared with them. The output's `scope` field, `"shared"` or `"all"`, records which non-default scope produced the listing. A default listing omits both `rel` and `scope`, so the code must handle their absence.

```typescript
if ("artifacts" in out && out.scope) {
  const owned = out.artifacts.filter((a) => a.rel === "mine");
  const received = out.artifacts.filter((a) => a.rel === "shared");
}
```